**Health data in Claude for Android: eligibility checks**

Health data in Claude for Android is read through Health Connect, Android's centralized platform for health and fitness data, and the integration is in beta. If the data isn't appearing or seems incomplete, verify the eligibility requirements. The user needs a Pro, Max, or Ultra plan, must be located in the US, and must be running Android 14 or later.